A procurement officer at a federal bureau has been asked to buy access to Claude for the bureau's staff. Before drafting anything, she needs to know who the other party on the contract would be, and whether the bureau must first line up an agreement with a cloud company.

For Claude for Government, the other party can be Anthropic itself. Procurement officers can contract with Anthropic directly and award on general-availability terms; Anthropic announced the platform's general availability for federal and state agencies on September 30, 2026. The second question also has a short answer: agencies do not need a separate cloud-provider relationship to get started with Claude for Government.